Effort level is a Claude API setting with two effects on thinking, the reasoning that is billed as output tokens. At a lower level Claude thinks less often, and it thinks for less time, so thinking spend falls. The risk is on hard tasks, which can lose quality. Developers should compare the levels on their own prompts before settling on one.